A release manager named Priya uses a small Claude Code mod that holds back her messages while she is on the `main` branch. It works most days, but once the check stalled and her message went to Claude regardless.

```javascript
on('prompt.submit', async ($, e, next) => {
  const branch = await $.process.run(['git', 'branch', '--show-current'])
  if (branch.stdout.trim() === 'main') return { drop: 'Switch branches first' }
  return next(e)
})
```

This is how Claude Code treats a failed hook. A hook is the JavaScript handler a mod registers for an event, and `next` passes the event onward. When a `prompt.submit` hook throws or times out before it calls `next`, Claude Code skips that hook, so the prompt still goes through. If Priya wants the prompt stopped when her check fails, she adds a `.catch` handler to the hook.